**Planning a Kubernetes cluster for self-hosted Claude Managed Agents. Which container runtime does Anthropic want under the sandboxes?**

Pick gVisor or Kata. Both are sandboxed runtimes, and on Kubernetes, self-hosted Claude Managed Agents uses one of them to put a boundary between the commands that agents run and the kernel of the node. Anthropic recommends that you use one of the two. The standard container runtime, `runc`, is the fallback for nodes that can run neither. It lacks that separation: under `runc`, agents' commands share the node's kernel, and a flaw in that kernel can give an agent control of the node and every pod on it.